**One entry in my long Claude Managed Agents domain list is malformed. Do I have to bisect to find it?**

No, the error locates it for you. When a domain on a `web_search` or `web_fetch` entry breaks a format rule, the 400 `invalid_request_error` message names the list and the entry's position, counting from zero. Take this Python config entry:

```python
{"name": "web_fetch", "allowed_domains": ["127.1", "arxiv.org"]}
```

The IP shorthand comes first, matching a message like `allowed_domains.0: IP addresses are not supported; provide a plain hostname like "example.com"`. Read it as list name, then index, then reason. Index `0` is the first item, so index `1` here would have pointed to `arxiv.org`.